**Q: Could MCP tunnels change or vanish after we've built on them?**

Yes. MCP tunnels on Claude Platform are a research preview on the Claude API, and Anthropic may modify or discontinue them at any time. They are offered "as-is", which means no commitment on uptime, on support or on continuity. A second dependency sits underneath: the transport relies on Cloudflare, a third-party network provider, and Cloudflare makes no availability commitment for it. Weigh both points before you make an important workflow depend on reaching private MCP servers this way. If those terms suit your project, request access at https://claude.com/form/mcp-tunnels.